**Q: I'm writing a cleanup routine in Rust for my Managed Agents objects. Can I just call `delete` on everything?**

No, because the available methods vary by object. In the Anthropic Rust SDK, these beta accessors fall into three groups:

- Vaults (`client.beta().vaults()`), vault credentials (`client.beta().vaults().credentials()`) and memory stores (`client.beta().memory_stores()`) have both `archive` and `delete`.
- Deployments (`client.beta().deployments()`) and session threads (`client.beta().sessions().threads()`) have `archive` but no `delete`.
- Session resources (`client.beta().sessions().resources()`) have `delete` but no `archive`.

Your routine can call `delete` on vaults, credentials, memory stores and session resources. For deployments and session threads, `archive` is the only one of the two methods available.